Neither Delete file nor Delete project in the Compliance API is sure to remove a user's original upload. In claude.ai's new projects experience, a project holds its own copy of any file that a user attaches to a message in it. Delete file, given the file's current ID, deletes that attachment, and Delete project deletes the whole project with its attachments. Either call can leave the file that the user uploaded. Both endpoints are for Claude Enterprise organizations only.